Anthropic's redesigned test selection service has a distributed architecture that, according to Sachin Malhotra's September 2026 article, is more expensive to run than the singleton (single-instance process) it replaced. In return it is much easier to scale and to memory profile. The project took a single engineer three weeks, and Malhotra estimated that a year earlier it would have been closer to a quarter.